The `--issue` flag of the `/legal-hold` skill, in the litigation-legal plugin of Anthropic's claude-for-legal repository, handles the first issuance of a hold. It uses the `docx` skill to write `legal-hold-v1.docx` into the matter's folder, `~/.claude/plugins/config/claude-for-legal/litigation-legal/matters/[slug]/`, where `[slug]` identifies the matter. It also appends an entry to the matter's `history.md` naming the custodians, summarizing the scope in one line and giving the next refresh date:

```
## [YYYY-MM-DD] — Legal hold issued

Hold issued to [N] custodians: [list].
Scope: [one-line summary].
Next refresh: [YYYY-MM-DD (default issued + 6 months)].
```